**Does a self-hosted Claude Managed Agents server phone home with telemetry? I assumed traces and metrics get shipped to Anthropic out of the box.**

They don't. Out of the box the server records no traces or metrics at all. Recording starts only when you turn them on with the standard OpenTelemetry environment variables, and from then on the server sends them solely to the destinations those variables point at. For metrics there is one more option, a Prometheus endpoint that exposes them, which is off by default.

Nothing accumulates on the server either, since it stores neither traces nor metrics. How long they last is set by your collector and your tracing backend.